`betas` is an optional argument, a list of strings, on the `anthropic_beta_tunnel` resource (an MCP tunnel) in the Anthropic Terraform provider. Its values are sent in the `anthropic-beta` header. They are added to two other sources of header values: `mcp-tunnels-2026-06-22`, which is always sent, and the `betas` configured on the provider itself. A change that touches only this list updates the tunnel resource in place.